**Where Claude Code keeps the values a user enters for a plugin**

The answers a user gives to a plugin's `userConfig` prompts end up in one of two places, depending on the field's `sensitive` flag. Take a plugin that asks for an ordinary `api_endpoint` and an `api_token` marked `"sensitive": true`. The token goes to Claude Code's credential store and stays out of the settings file. The endpoint, like every other non-sensitive value, is saved in the user's `settings.json` under `pluginConfigs`.